# Where `/compact` fits: a comparison of Claude Code size messages

`/compact` in Claude Code summarizes earlier turns, and it also drops accumulated images and attachments. Several different messages therefore point to it. This comparison covers when to run it and what the alternative is.

**Compaction-window warning from `/context`.** A compaction window is a token boundary that can be lower than the model's context window. After a warning about it, `/compact` frees space in a multi-turn conversation by summarizing the earlier turns. `/clear` is the choice for starting fresh.

**`Request too large`.** This error concerns the API's 32MB request limit. Provided that the message doesn't say `compacting cannot make it fit`, run `/compact` to shed the images and attachments that have piled up. One measured form, shown on a direct connection to the Claude API, is also handled automatically:

```text
Request too large (max 32MB; 20.1MB of about 33.4MB is images or documents).
```

It identifies images or documents as the cause, and Claude Code strips them and retries the request.

**Many-image dimension limit.** For `An image in the conversation exceeds the dimension limit for many-image requests (3000px)`, run `/compact` at the Claude Code prompt if the message names it, which removes old images from context. You can also start a new session with fewer images. The number in parentheses is the pixel limit that the API's error named.

**When `DISABLE_COMPACT` is set.** Both `/context` warnings, the `Context exceeds ... limit` form and the compaction-window form, name `/clear` in place of `/compact`.